An animation-storyboard service discovered by accident that files from agent sessions it had deleted were still sitting on cluster disks. Artists have since asked twice for old drafts, and the developer recovered them from there. Now a version bump is scheduled.

That recovery trick depends on the release. Some earlier releases of self-hosted Claude Managed Agents on Kubernetes keep the `/workspace` volumes of deleted sessions. Upgrading from one of those releases deletes the volumes, and the deletion is permanent.

The order of work is therefore fixed: copy out every file worth keeping, and upgrade afterward. The habit also has to change once the upgrade is done. In the current behavior, deleting a session frees its volume, usually within 20 minutes, so drafts should be copied out before a session is deleted.